Before approving an automated reviewer for newcomers' pull requests, a team lead named Aisha asks a simple question: which tools does the setup list for it?

In Claude Code Action, the GitHub action that runs Claude Code on pull requests and issues, the answer sits in the `claude_args` input. The external contributor review workflow in the solutions guide (`docs/solutions.md` in `anthropics/claude-code-action`) passes this `--allowedTools` list:

```yaml
claude_args: |
  --allowedTools "mcp__github_inline_comment__create_inline_comment,Bash(gh pr comment:*),Bash(gh pr view:*)"
```

Aisha can read three entries there. The first is the tool for inline comments on specific code, which the example prompt requests for code-specific feedback. The other two allow the `gh pr comment` and `gh pr view` commands through Bash. The guide also warns that, as written, this workflow doesn't run Claude on pull requests from forks, the origin of first-time contributors' pull requests.